**Prefill errors on Claude 4.5 and earlier models**

A prefill, meaning an `assistant` message placed last in `messages` for Claude to continue, is accepted by Claude 4.5 and earlier models unless the model is retired on the platform in use. Two mistakes still make the Claude API answer with a 400 error. The first is ending the prefilled text with whitespace. The second is setting `output_config.format`, the structured outputs setting, in the same request. Each error's `message` states which cause applies.